**The hooks of Claude Code's diff mod**

A mod is a Claude Code plugin whose behaviour lives in a hooks module that attaches functions to engine events. For the diff mod, which provides the `/diff` pane, that module is `hooks/register.ts`, and everything under `hooks/` is its parts. It hooks `session.start`; `ui.render` of `PromptHint` and `Pane`; `command.run` of `diff`, `clear` and `resume`; the pane's `ui.close`, `ui.scroll`, `ui.focus` and `ui.key`; `tool.call` of `Edit`, `Write`, `NotebookEdit`, `Bash` and `PowerShell`; `turn.complete`; and `prompt.submit`.

Setup happens in `session.start`, which runs no git. It binds the engine once, registers `/diff` unless another `/diff` is listed (the plugin then idles), and asks `vcs.detect` for the git root, which survives `/clear` and `/resume`. If a resumed session's turns edited files, it opens the pane the way a first edit would.

Commands control the pane's life. Running `diff` pins the repository when none is pinned and the pane is closed, toggles the pane, reports which way it went, and remembers the choice; a second run begun before the first finishes is ignored. Both `clear` and `resume` discard the session's state along with the pinned repository, but they part ways on the pane: `/resume` closes it, while `/clear` leaves an open pane up and reads its repository afresh.

Two hooks sit at the edges of a turn. At `prompt.submit`, a file armed through its ask button is checked again, its hunks join the prompt's context, and it is disarmed, except when the input is a task's notice, a scheduled prompt or a peer's message. At `turn.complete`, once a main-loop turn ends with the pane seen, the next poll asks a version-control system other than git for its `revision` anew.